"Can I slice it by anything I like?" asks a product manager at a news-aggregation company, looking at a mock-up of an internal Claude usage explorer. The developer needs to know which dropdowns the explorer can offer.

With the legacy Usage and Cost API, the `/v1/organizations/usage_report/messages` endpoint filters on seven dimensions: API key, workspace, model, service tier, context window, data residency and speed. Each of the seven also works for grouping. A filter narrows the report to matching usage, while grouping splits the results along a dimension, and a request can combine them, as in `speeds[]=fast&group_by[]=model`.

The endpoint serves Claude Console organizations and needs Admin API credentials. Since the explorer is new work, the developer should weigh the Usage and Cost Analytics API: it is in beta, is recommended for new integrations, and has more grouping and filtering dimensions.